Saved checkpoints from an organization's Access Transparency transparency log on Claude Platform (in beta) remain verifiable after a planned rotation of signing keys. A checkpoint is the signed summary of the log, and checking it needs the matching public key. Older keys are kept in the published list, and an incoming key appears there ahead of its first signature. The list is served in-band by the verifier keys endpoint.